Benchling's stated vision, as described in Anthropic's case study, goes beyond automating routine tasks. Working with Anthropic and AWS, the biotech R&D platform aims for AI systems that design experiments, guide data collection and optimize protocols in real time. The goal is to amplify scientists rather than replace them. Co-founder Ashu Singhal said of scientific use cases: "These are some of the hardest reasoning problems out there—and solving them will define the next generation of AI."